Artifacts in Claude are shareable, on-brand designs, slides and documents, as described on Anthropic's product overview page. A user can edit an Artifact directly or tell Claude what to change. They are one of several kinds of output the page lists. Claude also returns editable, polished files ready for review, and it builds interactive visuals, such as charts and diagrams, right in the conversation.